Centralized logic and easier auditing are the reasons given for keeping nested IF statements such as `=IF($B$6=1,[Bear block cell],IF($B$6=2,[Base block cell],[Bull block cell]))` from being scattered through a discounted cash flow model. Projections instead point at one column of INDEX or OFFSET formulas, like `=INDEX(B10:D10, 1, $B$6)`, which read a selector cell (B6 here) coded 1=Bear, 2=Base, 3=Bull. DCF Model Builder, the `dcf-model` skill in the model-builder plugin of anthropics/financial-services, calls this the consolidation column approach.